**Q: Big picture before I dig in: what can custom tools on a self-hosted sandbox worker actually do for a Claude Managed Agents project?**

They cover two jobs. The first is serving a tool you wrote: you declare it on the agent, register the implementation with your worker, and the worker runs it when the agent calls it. The second is exposing an MCP server that lives inside your network. The worker acts as the MCP client, the server's tools are declared on the agent as custom tools, and no MCP tunnel has to be run.

In both cases the code executes in your sandbox, and the worker posts the result back to the session. The feature is in beta, under the header `managed-agents-2026-04-01`.